Rafael has watched Claude generate a batch of config files in a Code tab session in Claude Desktop, and now he wants to poke at them in the editor he has used for years. His routine so far is to ask for the folder path, copy it, and paste it into the editor's open dialog.

The session's **⋯** menu offers a shorter path. It appears after the session title and on the session's row in the sidebar. Rafael selects **Open in** and then picks one of his installed editors, and the session's folder opens in that app.

The same **Open in** list includes his file manager. When he only needs to drag a generated file somewhere else, he picks the file manager and gets the session's folder there.